Logging `_request_id` is the step to take when you report a Claude API failure to Anthropic. In the Anthropic Python SDK, this property sits on every response object and holds the value of the `request-id` response header. Record it and include it in the report. The leading underscore is no obstacle, since `_request_id` is public.

```python
import anthropic

client = anthropic.Anthropic()
message = client.messages.create(
    model="claude-opus-5-6",
    max_tokens=1024,
    messages=[{"role": "user", "content": "Translate 'good morning' into French."}],
)
print(f"Claude request ID for failure report: {message._request_id}")
```